"It used to just get into the booking site on its own," says Devika, who coordinates volunteers for a food bank and lets Claude reserve a community hall. More than 90 days have passed since she stored the site's password, and now Claude can't sign in by itself.

Her stored password has expired, which happens 90 days after the last save in Claude's saved logins (a beta feature rolling out gradually on Pro, Max, and Ultra plans in the US). She can type the password again the next time Claude tries to sign in to that site. Devika had set the login to "Always allow," the mode in which Claude can sign in without asking, and she may need to turn that setting on again. She can check it under Settings > Capabilities > Saved logins by selecting the login.